The founder of a small developer-tools startup has run out of warm introductions. She needs names of companies she hasn't approached before, and she has a clear picture of the right fit: mid-sized manufacturers in one region that run a particular set of software.

Building that kind of list is one of the jobs of the Common Room connector for Claude. According to its listing in the Claude marketplace, the connector can build prospect lists of net-new companies by industry, size, tech stack or location. Her picture maps onto those four criteria: manufacturing is the industry, mid-sized is the size, the software they run is the tech stack, and the region is the location. After adding Common Room to Claude, she can describe the companies she wants in those terms and ask for a prospect list.